**Q: I always hard-code the full versioned model ID in Claude Code because I assumed that's the safe choice. Now I get "There's an issue with the selected model." Should I be doing something else?**

The right fix depends on your provider. The error means the configured name wasn't recognized or your account lacks access to it.

On the Anthropic API, use an alias such as `sonnet` or `opus` instead of a full versioned ID. In non-interactive mode (`-p`), for example, pass `--model sonnet`. One trade-off comes with that: an alias resolves to a default model, and the default can change over time.

On a third-party provider, the advice differs. Pin a current model version there.